**What's `max_characters` for, and which text editor version has it?**

`max_characters` is an optional parameter of Claude's text editor tool that controls the truncation length when viewing large files. It arrived with `text_editor_20250728`, the updated version of the tool that Anthropic released on July 28, 2025. Because the parameter is optional, you can use `text_editor_20250728` without setting it, and add it when you want to decide how much of a large file is shown before truncation.

That release also fixed some issues from previous versions of the text editor tool. If your integration still names an earlier version, `text_editor_20250728` is the one that introduced both the fixes and the new parameter.